An engineer at a sales-call analytics company has a spreadsheet of client firms and a ticket that reads "work out who can get the no-retention option." She needs to know the order of work before she touches the request code, which calls Claude.

For zero data retention (ZDR) on the models that the eligibility check covers, Claude Platform sets out this sequence for a platform's end customers (its own customers):

1. Check each end customer against Anthropic's criteria. One way is to match them against Anthropic's eligibility list, with the matching done on the platform's own systems.
2. Separate eligible traffic from other traffic.
3. After creating user profiles, mark the end customers who are eligible.

Her spreadsheet feeds the first step. Marking waits until the user profiles exist, since each marked end customer needs one.